**Terminal panel access in local Code sessions**

The Terminal panel in local Code sessions on macOS and Linux changed for third-party deployments in Claude Desktop v4.23118.0 (2026-11-05). Where an organization's configuration sets `allowedWorkspaceFolders`, or leaves `coworkEgressAllowedHosts` unset or without `*`, Claude could still read the panel's tabs but no longer opened them or typed in them. The user's own use of the panel did not change.